**Wait for the requested model, or switch?**

A developer whose message thread (beta, Claude API) keeps getting answers from a fallback model has two options. Doing nothing leaves the SDK thread helper re-creating the thread with the whole conversation on every turn, since none of those turns is stored, until the requested model responds and continue requests resume. Switching is a manual step: build a new thread from the helper's params (`thread.params` in Python) with `model` set to the fallback model, using parameters that this model accepts. That new thread must leave out `fallbacks`.